**Carrying recent screenshots through a compaction event**

Compaction swaps a conversation's history for a summary, yet a computer use agent still needs a few recent screenshots so it can see what it is currently looking at. When the Claude API performs the summarizing itself through server-side compaction, a beta feature as of May 13, 2026, the latest messages and their screenshots can be attached across each compaction event. Anthropic's instruction for doing this is to set `pause_after_compaction`.